**Recording departures from a skill's steps in skill-creator**

Skipping an optional logging step, or inventing an approach instead of following one of the skill's steps, are sample issues in the `analysis.json` schema of the skill-creator plugin (anthropics/claude-plugins-official). The post-hoc analyzer's output lists such problems under `issues`, next to a numeric `score`, once for the winning side and once for the losing side. Even the winner can have an issue, as this sample entry shows:

```json
"winner": {
  "score": 9,
  "issues": ["Minor: skipped optional logging step"]
}
```

The `winner` and `loser` entries together make up the `instruction_following` object.